**Giving a local managed MCP server a proxy**

A locally run MCP server that must reach the network through a proxy does not inherit one from Claude Desktop on 3P, so you supply `HTTPS_PROXY` yourself. There are two places to do it in the server's entry: put the variable in `env`, or print it from the `envHelper` script. Admin console users fill in the **Environment helper script** field. This holds for local (`stdio`) servers listed in `managedMcpServers`.